Diego, who handles platform tooling for a small team, is connecting an outside tool server to Claude Code in VS Code. He has copied a whole one-line launch command from the server's instructions and would rather paste it once than break it into pieces himself. He also wants to confirm later where each server applies and where it lives.

Claude Code 2.1.336 improved the VS Code extension's MCP dialogs, where such servers are added and inspected. A plain command line pasted into the Command field is now split, so Diego can paste his line there. When he signs in to a claude.ai connector, the sign-in says how it ends. In the new look, a server's page shows its scope and address.

The splitting is stated for a plain command line, and the scope and address display is stated for the new look.